Asking for one employee's sessions works differently on the two Compliance API lists available to Claude Enterprise organizations. Sessions on users' machines, at `/v1/compliance/apps/sessions/local`, cannot be filtered by user at all. Cloud sessions, at `/v1/compliance/apps/sessions/remote`, can be restricted to specific users once their IDs are known. Organization-wide listing needs no IDs first; when IDs are needed, they come from List organization users.